**How to keep an audit trail of Claude bash tool commands in Python**

An application that offers Claude the bash tool (`bash_20250124` in the Claude API) executes the commands itself and should treat them as untrusted. The session belongs in a container, virtual machine, or similar isolated environment, under the user with the fewest privileges that can do the job. An audit trail complements that isolation by showing afterward what ran.

**Step 1: Use a single wrapper.** Send every command through one function. Here `session` is your persistent bash session, and `execute_command` runs a command and returns its output.

```python
import logging

logging.basicConfig(level=logging.INFO, format="%(asctime)s %(message)s")


def execute_and_log(session, command):
    logging.info("command=%r", command)
    output = session.execute_command(command)
    logging.info("output=%r", output[:200])  # first 200 characters
    return output
```

The command is logged before execution, so a record exists even if the command hangs or breaks the session. The output is logged on completion, limited to its first 200 characters.

**Step 2: Choose a destination.** With this configuration the records go to `stderr`. To retain them, send them to a file or into your logging pipeline.

**Step 3: Add context.** Extend each record with whatever connects it to the request in your application. The end user and the `tool_use_id`, which identifies the specific tool call, are good examples.

**Step 4: Size the reply to Claude separately.** The `output[:200]` slice affects only the log, and the function still returns the full output. To prevent token limit issues, truncate large output before it goes into the `tool_result`. One approach keeps the first 100 lines (`max_lines=100`) and appends `... Output truncated ({len(lines)} total lines) ...` through an f-string, where `lines` is the output split on newlines.